A construction estimator is handing a cost workbook to a colleague and wonders where the explanations should live: in the script that generated it, or in the spreadsheet the colleague will open. The code style guidelines of the xlsx skill in the excel-demo of anthropics/claude-agent-sdk-demos treat the two differently.

For the Python that performs Excel operations, the skill tells Claude to write minimal, concise code. That means no unnecessary comments, no verbose variable names, no redundant operations and no unneeded print statements.

The Excel file itself is where documentation goes. The skill asks for comments on cells with complex formulas or important assumptions, documented data sources for hardcoded values (numbers typed in rather than calculated), and notes for key calculations and model sections. For the estimator, a typed-in material price would carry a note on where it came from, while the generating script stays short.